If the launch step of Claude Tag setup displays public channels from the paired Slack workspace and none is selected, launching is blocked. Picking one or more makes the **Launch Claude Tag** button available, and Claude Tag (Claude working in Slack channels) is present in those channels and ready to be tagged as soon as it launches. A launch step with no channel list works differently: launch, open a channel in Slack, and run `/invite @Claude`. Both cases belong to the step named **Add Claude to your channels**.